Every time Dele rewrites the instructions for his product-description generator, he pastes in three sample items, reads Claude's answers and decides by feel whether things improved. He works on an online shop that calls Claude through Vertex AI, and he suspects his gut checks are missing problems.

What he needs to study is prompt evaluation, and the Claude Academy course "Claude with Google Cloud's Vertex AI" devotes its second module, "Prompt evaluation", to it. The lessons cover a typical eval workflow ("eval" is short for evaluation), generating test datasets and running the eval. Two further lessons address scoring: model-based grading and code-based grading.

The lesson on generating test datasets speaks to his three-sample habit, while the two grading lessons speak to his reliance on reading and guessing. A quiz on prompt evaluation ends the module.